A firmware company has its Claude Managed Agents sessions do their work on the company's own test benches through a self-hosted environment. The lab lead asks for a chat message every time a unit of work on those benches changes state, and an engineer plans to get it from the notification endpoint already registered in the Console.

That plan will not work. Managed Agents webhooks report state changes of resources by POSTing to an HTTPS endpoint, but an environment's self-hosted work items emit no webhook events, so there is no type to subscribe to. The environment types (`environment.created`, `environment.updated`, `environment.archived`, `environment.deleted`) describe the environment resource, not the work items.

The engineer can still subscribe to session events such as `session.status_run_started`, `session.status_idled` and `session.status_terminated`, which report the state of the session rather than of any work item.